**`user.custom_tool_result`**

`user.custom_tool_result` is the event that returns a custom tool's output to a Claude Managed Agents session. Its `custom_tool_use_id` is the ID of the `agent.custom_tool_use` event being answered, and its `content` holds the output as text blocks. The Claude Python SDK sends it with `client.beta.sessions.events.send`, where `call` is that tool-use event and `BETAS` holds the values for `betas`:

```python
client.beta.sessions.events.send(
    session.id,
    events=[{
        "type": "user.custom_tool_result",
        "custom_tool_use_id": call.id,
        "content": [{"type": "text", "text": output}],
    }],
    betas=BETAS,
)
```